A Python agent built on the Claude Agent SDK can pick up Claude Code settings from the user and project level, and run in a permission mode that the CLI chose, without the developer asking for either. This happens from version 0.2 of the `claude-agent-sdk` package onward when two options are left unset. The fix is to state both on `ClaudeAgentOptions`: an empty list for `setting_sources`, and a named mode such as `"default"` for `permission_mode`.

```python
ClaudeAgentOptions(
    setting_sources=[],
    permission_mode="default",
)
```